**New to the Anthropic Terraform provider. How do I tell which resources are guarded against deletion, and do I need to opt in?**

There's nothing to opt in to. The guard is an argument called `deletion_protection`, which makes the provider stop with an error instead of destroying or replacing a resource, and its default is `true`. That default also applies to a resource that you import and to one that an earlier provider build created, so older infrastructure is protected too.

Resources such as `anthropic_workspace`, `anthropic_service_account`, `anthropic_federation_rule` and `anthropic_skill` have the argument. Those four are examples, not the complete set. To check a particular type, open its page on the Terraform Registry at https://registry.terraform.io/providers/anthropics/anthropic/latest/docs, where the argument is shown.